Noor operates her company's own machines for running Claude Code sessions. Her monitoring treats exit code 0 as normal for a job replaced by a newer one, and it has begun raising alerts. She also finds that a session left waiting for someone's approval came back with a newly fetched copy of the repository.

Both trace to self-hosted runner changes in Claude Code 2.1.323 (November 12, 2026):

- The exit code of an on-demand runner whose work order was superseded was reverted to 1. Versions 2.1.321 and 2.1.322 had changed it to 0.
- A session waiting at a connector's approval prompt or sign-in inside a running tool is released as paused at the idle or lifetime limit. A late answer resumes it from a fresh clone.

Noor updates her monitoring to expect 1 for superseded work orders and tells approvers what a late answer does.